**`config.networking` in a Get Environment response**

`config.networking` holds the network settings of the cloud environment in the sample response of the Claude API's beta Get Environment endpoint. It has four fields: a `type` of `"limited"`, the boolean `allow_mcp_servers` set to false, the boolean `allow_package_managers` set to true, and an `allowed_hosts` array with one entry.

```json
"networking": {
  "allow_mcp_servers": false,
  "allow_package_managers": true,
  "allowed_hosts": [
    "api.example.com"
  ],
  "type": "limited"
}
```

These values belong to the example environment named `python-data-analysis`.